A request to `POST /v1/tunnels/{tunnel_id}/certificates` may include or omit the headers `anthropic-version` and `anthropic-workspace-id`, since both are optional strings. The beta header is different: `anthropic-beta: mcp-tunnels-2026-06-22` has to be sent. These header rules belong to Create Tunnel Certificate in the Tunnels API, a research preview within the Claude API.